Scanning her list of Claude jobs, site reliability engineer Hana finds a log-analysis task with a grey icon. It isn't green like the finished ones or red like the one that errored, and she doesn't remember touching it.

Grey is the Stopped state in agent view, the research preview screen in Claude Code that `claude agents` opens. A background session shows as Stopped for one of three reasons:

- You stopped it yourself, with `Ctrl+X` or with `claude stop`.
- Its process was ended from outside Claude Code.
- It ended while the background service was off.

Since Hana used neither `Ctrl+X` nor `claude stop`, the other two causes are the ones to consider. Stopped differs from Failed, shown in red, which means the task itself ended with an error.